**Zoom Contact Center iOS: how do I set up the context?**

The iOS Service Patterns file in the Zoom plugin (Anthropic's knowledge-work-plugins repository) creates a `ZoomCCContext()`, fills in three properties, and assigns it to the shared interface:

```swift
let context = ZoomCCContext()
context.cacheFolder = NSSearchPathForDirectoriesInDomains(.documentDirectory, .userDomainMask, true).first!
context.userName = userName
context.domainType = .US01
ZoomCCInterface.sharedInstance().context = context
```

Here `cacheFolder` points to the app's documents directory, taken as the first result of the `NSSearchPathForDirectoriesInDomains` call. `userName` comes from a variable in your code, and `domainType` is `.US01` in this example. The last line hands the configured context to the `ZoomCCInterface` singleton through its `context` property.